**Q: First time touching Claude analytics. I want a printout like "date, model, tokens" for September 1–7, 2026, in Python. Will it come out in date order?**

Call the beta Usage and Cost Analytics API with daily buckets, grouped by model. This assumes your key is in `ANTHROPIC_API_KEY`:

```python
import anthropic

client = anthropic.Anthropic()

rows = client.beta.organization.analytics.usage.list(
    starting_at="2026-09-01T00:00:00Z",
    ending_at="2026-09-08T00:00:00Z",
    time_bucket_width="1d",
    group_by=["model"],
    limit=10,
)

for row in rows:
    print(f"{row.starting_at} {row.group.model}: {row.usage.total_tokens}")
```

The output is ranked by size, with the largest `total_tokens` first, so dates will be interleaved. Setting `order_by=time` returns rows bucket by bucket instead. You get one row per model and day that has usage, which means a model that was idle on a given day has no row for it. The `limit=10` value is a page size, and the Python SDK fetches later pages as the loop runs.